**The backup used to finish before the migration. Does it still?**

Our `claude-opus-5-6` agent calls `backup_db` and then `run_migration`. With ordinary results the order took care of itself. I'm moving `backup_db` to async tools on the Messages API. Anything to change?

**Answer:** Yes, that ordering is no longer assured. Once you answer `backup_db` with `status: "running"`, `claude-opus-5-6` keeps working, and it can call `run_migration` while the backup is unfinished. The same holds for a deploy, a payment, or any risky step that depends on an approval or a check.

Put the gate in your application: have the `run_migration` handler look up the backup's outcome in your own records and refuse to run until it has passed. Don't count on Claude's reading of a tool result to hold the step back.